**MCP tunnels Troubleshooting guide: what it diagnoses**

Anthropic publishes a guide named Troubleshooting for MCP tunnels on Claude Platform, which are in research preview and need an access request. It helps diagnose three categories of failure: connectivity issues, TLS issues, and routing issues. For a tunnel stack installed with the Anthropic Helm chart, it is meant to be consulted together with the pod logs when end-to-end verification fails. These commands show the logs of the two containers, `mcp-proxy` and `cloudflared`:

```bash
kubectl -n mcp-tunnel logs deploy/mcp-tunnel -c mcp-proxy
kubectl -n mcp-tunnel logs deploy/mcp-tunnel -c cloudflared
```